**Q: What does `setup.sh` in the Sentry triage quickstart provision, and from which files?**

In the Sentry triage quickstart for Claude Managed Agents, `agents/setup.sh` first records your Sentry organization and project slugs, which are not secret, in `sentry-config.json`, a file the repository ignores. It then runs the `ant` CLI's `ant apply` on three files:

- `agents/sentry-triage.md` defines the agent. Its frontmatter is the configuration and its prose is the system prompt.
- `environments/sentry-triage.yaml` defines the environment.
- `vaults/sentry-triage.yaml` defines the vault.

`ant apply` never touches a secret, so it does not create the Sentry credential. For that, `setup.sh` goes on to run `oauth_setup.py`, which opens the browser authorization and creates the credential.